# Self-test: name the Claude Managed Agents feature

Each prompt describes a need in Claude Managed Agents (beta). Try naming the mechanism before reading the answer.

**1. A script goes straight to creating a session, with no other setup. What is missing?**
An agent. Creating one with `POST /v1/agents` is the required first step, since every session (one run) references it. Later changes go through `POST /v1/agents/{id}`, which updates the versioned agent, so there is no reason to re-create it.

**2. A draft should be reworked until it measures up to a rubric.**
Send a `user.define_outcome` event. It begins an outcome, an iterate loop in which a grader assesses the work. The evaluation shows up as `span.outcome_evaluation_*` events.

**3. One agent should coordinate several subagents.**
Configure this on the agent:

```
multiagent: {type: "multiagent_20261001", subagents: {...}, workflows: {type: "enabled"}}
```

Pair it with a system-prompt line that says when to start a run. Such a setup involves session threads and cross-posted tool confirmations.

**4. Model inference has to be pinned to one geography.**
Set `model.inference_geo` on the agent. This data residency field can be overridden for an individual session, and a roster uniformity rule applies.

**5. A backend asks for session status every few seconds. What replaces the loop?**
A webhook endpoint registered in the Console. The handler verifies the delivery by HMAC and then fetches the full details, because the payload itself is thin.